At a toy manufacturer, designers use Claude in claude.ai while the web-shop engineers build on an organization in Claude Console. Everyone signs in through the same company login. A developer who wants event history from both groups has drafted two separate activation requests.

One is enough. A Claude Enterprise tenant has a single **parent organization**, which centralizes identity, SSO and SCIM for the workload organizations beneath it. Those workload organizations are called its **linked organizations**, and the designers' and engineers' organizations are both linked.

The Compliance API, which provides the Activity Feed of organization events, is enabled at the parent level. Enablement then cascades to every linked organization, in claude.ai and in Claude Console alike. The developer sends one request to whoever manages the parent organization and drops the per-team requests.